**Q: I'm setting up GitHub analytics for Claude Code. I got through the GitHub login, but our GitHub org isn't in the list to pick from. Now what?**

Ask one of that GitHub organization's owners to link it to your Claude organization. That link is the fix for a missing entry in the authentication step, where you select which GitHub organizations to include in the analysis. This step is the last one in enabling Claude Code contribution metrics, the public beta on Claude for Teams and Claude for Enterprise plans that shows PRs and lines of code shipped with Claude Code assistance. It comes after the Claude GitHub app is installed and the "GitHub analytics" toggle is enabled at claude.ai/admin-settings/claude-code.